**Quickest way to try my admin credential against the Claude Admin API from Python?**

Retrieve the organization info. The default client in the Python SDK picks up its credential from the environment: an Admin API key from `ANTHROPIC_API_KEY`, or an access token from `ANTHROPIC_AUTH_TOKEN`. Set the variable that matches your credential and construct the client with no arguments:

```python
import anthropic

client = anthropic.Anthropic()

organization = client.organization.retrieve()

print(f"id: {organization.id}")
print(f"name: {organization.name}")
```

The returned object gives you `organization.id` and `organization.name`. The code is identical for both credentials. To test an `org:admin` access token, unset `ANTHROPIC_API_KEY` first, because the SDK prefers the key while that variable is set.